**Project memory directory in Claude Desktop on 3P**

`local-agent-mode-sessions/.../spaces/<projectId>/memory/` is the on-device folder where Claude Desktop on third-party (3P) keeps the memory, meaning Claude's saved notes, for one project. Every project has its own folder of this form. Tasks that run inside the project read these notes and update them, and that includes scheduled tasks. Such tasks make no changes to the files under `local-agent-mode-sessions/.../memory/memory/`.